**Q: I've used Claude to search and read my Drive files for a while. What I really want is to change a spreadsheet or a slide deck in place. Is that supported?**

Yes, through the Google Workspace connectors, which link Claude to Google's services. They let you edit three kinds of files live: Google Docs, Google Sheets, and Google Slides. Your spreadsheet and your deck are both covered, provided they are Sheets and Slides files.

The support article "Use Google Workspace connectors" covers live editing: https://support.claude.com/en/articles/10166901-use-google-workspace-connectors. That article also contains setup steps for a Google Workspace admin, which are worth passing along if your organization has one.